To keep DeFi positions visually apart from ordinary token holdings, every wallet card in the TRES-versus-DeBank discrepancy report is split in two. Position rows go at the top, inside a dedicated box with a dark purple background (`#1a1033`) and a purple border (`#7c3aed`), and only after that box comes the table comparing regular token balances. This layout is marked as critical in `tres-asset-balance-validation`, the balance-checking skill of the TRES Finance plugin for Claude Code.